Grace keeps her plugin's test scenarios in a folder called `checks`, wants machine-readable scores for a dashboard script, and prefers that the report stay on her own computer.

Three options of `claude plugin eval` (Claude Code v2.1.269 or later) cover those wishes. `--eval-dir <dir>` names the directory below the plugin that holds the cases. By default that is the manifest's `experimental.evals` value, or `evals` when the manifest doesn't set one. `--json [path]` prints the result document to stdout, or writes it to a `.json` path if one is given. `--no-publish` keeps the HTML report local.

```bash
claude plugin eval . --eval-dir checks --no-publish --json results.json
```

The target goes before `--json`, since a later one can be read as the output path.